The Threat Intel Enrichment agent and the Threat Model skill are the open-source tools Anthropic lists for its "Build threat context" use case. In that use case, Anthropic says Claude derives a threat model from a team's codebase and past vulnerabilities. Claude then enriches raw indicators with infrastructure links, attribution and ATT&CK mapping, so that analysts start with context.